**Q: Since I use structured outputs, I can delete my error handling for bad JSON when I move to Claude Sonnet 5.6, right?**

A: Keep it, or add it if you have none. Messages API code that uses structured outputs or strict tools, both of which rely on a schema you supply, should handle output that fails that schema on Claude Sonnet 5.6. The schemas themselves need a review too: remove any nonstandard keywords from them before you switch. Neither step depends on where you start. They hold for migrations from Claude Sonnet 5.5, 5, 4.6, 4.5 and 4, and from Claude Haiku 5.5 and 4.5. Try the cleaned schemas in a development environment before moving production traffic.